For its annual report, a food-bank network wants to count cloud sessions going back to January. The developer takes the query used for recent activity, moves its start date back ten months, and receives a 400 `invalid_request_error`:

```text
With order_by=updated_at, updated_at.gte or updated_at.gt must be within the last 30 days. To read older sessions, use order_by=created_at.
```

In the Claude Compliance API, sorting remote (cloud) sessions by update time serves polling for new activity, and its first-page bound cannot be more than 30 days ago. Older sessions are read by listing in the default order, which is `order_by=created_at`:

```text
GET /v1/compliance/apps/sessions/remote?order_by=created_at
```

The developer also removes the `updated_at.gte` parameter, because `updated_at` filters are accepted only with `order_by=updated_at`. This endpoint returns no `has_more`, so the loop sends each `next_page` value as `page` and ends when `next_page` is `null`.